The Movena plugin, which links Claude to Movena so that gym owners, staff and members can ask questions, carries two stated limits in its Claude marketplace listing. First, it is read-only. Second, it works only when the user has given approval in Movena. The listing puts both conditions in one line: "Read-only, and only with your approval in Movena."